**How to check hooks, scripts and settings when moving to Claude Code 2.1.300**

Some configurations that earlier Claude Code versions accepted are handled differently in 2.1.300. Work through these four checks.

1. **Review hooks that return `updatedInput`.** PreToolUse and PermissionRequest hooks can supply `updatedInput` for a tool call. As of 2.1.300 that input is validated the same way as Claude's own input. Unknown keys are dropped, and if the tool rejects the input, the call is denied. Make sure each hook produces only input the tool accepts.

2. **Look for `setMode` in approvals used in Cowork cloud sessions.** When a `PermissionRequest` hook allows a call there and includes a `setMode` update, the update is ignored. The rest of the approval still applies, so the call is allowed but the hook cannot be relied on to change the mode.

3. **Remove two flags from `claude remote-control` scripts.** The `--sandbox` and `--no-sandbox` flags had no effect and were removed. Passing either one now exits with an error:

   ```bash
   claude remote-control --sandbox   # exits with an error in 2.1.300
   ```

   To sandbox sessions, set `sandbox.enabled` in settings.

4. **Search settings for certificate, proxy and git variables.** In sessions that use `CLAUDE_CODE_PROVIDER_MANAGED_BY_HOST`, CA-bundle, tool-proxy, git TLS and git config variables such as `SSL_CERT_FILE` are ignored when they come from settings. When the session runs under Claude Desktop, only the ones in project settings are ignored.